A mobile banking app team lets Claude read its design-system repository and now wants Claude to push changes there too. A developer adds the repository to the write list and gets a `400` back.

The team is using the Claude Tag API, a beta for Claude Enterprise organizations only. A Bundle, which holds the instructions, repositories, plugins, credentials and domain entries given to Claude, has two repository lists: `repositories` grants write access, and `read_only_repositories` holds read-only access. The developer sent only `repositories` (`Repositories` in C# and Go), and an added entry covered a repository that is read-only in the Bundle. The code in `error.details.error_code` is `repository_read_only`.

Since the team wants write access, the fix is to send `read_only_repositories` along with `repositories`. Had the upgrade been accidental, dropping the entries named in `error.details.repositories` would keep the access read-only.